**Exercise: one email claim, four database rows**

A first-time user completes Sign in with Claude (a beta service), and no account holds the ID token's `sub`, the user's per-app identifier. The token's `email` claim is `Ana.Ruiz@example.com`. The app queries its accounts for that address, ignoring case, and gets four rows back. A database can match addresses that aren't the same, and accepting such a row could put the user inside a stranger's account. The app therefore rechecks every row in its own code:

```python
ASCII_LOWER = str.maketrans(
    "ABCDEFGHIJKLMNOPQRSTUVWXYZ", "abcdefghijklmnopqrstuvwxyz"
)

def same_address(claim: str, stored: str) -> bool:
    return claim.translate(ASCII_LOWER) == stored.translate(ASCII_LOWER)
```

This Python function folds only A to Z, since a built-in case function might alter other letters too. It compares whole addresses and strips nothing.

| Stored address | Match? | Reason |
|---|---|---|
| `ana.ruiz@example.com` | Yes | Only A to Z case differs |
| `anaruiz@example.com` | No | Dots are kept |
| `ana.ruiz+shop@example.com` | No | Text after `+` is kept |
| `ána.ruiz@example.com` | No | `á` is not `a` |

The three rejected accounts don't have the user's address, so the app leaves them untouched.

Suppose instead that no row passes. The app would create an account, but Section 2 of Anthropic's Linked Identity Terms requires it to first present its own terms and a privacy policy that covers Sign-In Data, such as name and email address. Those terms also require deleting that data within 30 days after the account with the app closes or at the user's request, unless law requires keeping it.

An upsert keyed on the address, or an authentication library that links by email, is allowed only if it follows every account-linking rule, including this exact comparison.